**Q: `/one-pager` in the Investment Banking plugin: what are the steps, in order?**

The command, part of the Investment Banking plugin in Anthropic's anthropics/financial-services repository, lays out five steps for building a one-page company strip profile:

1. Gather company information, using the name or ticker you supply or asking for one.
2. Check for available PowerPoint (PPT) template skills.
3. Load the `strip-profile` skill, which carries out the creation of the profile.
4. Do a visual review of the finished slide.
5. Deliver the output.

The template check comes before the slide is built, and the visual review sits between creation and delivery.